Before revoking anything after an MCP tunnel credential leak in Claude Enterprise, look at what the tunnel's page displays. If there is no **Connect tokens** section, or if you see a **Beta token** or a **Beta** badge, the standard leaked-token steps are not where you begin. Such a page sends you to the procedure for responding for a research preview tunnel.